The stored customer issuer is what each grant's `iss` claim is compared with in Claude Managed Agents workload authorization grants (agent-identity JWTs, in beta by request). It's an Anthropic URL that identifies the organization running the agents, and it starts with `https://identity.anthropic.com/issuers/`. Once per customer, get the URL through a channel where you can confirm the customer's identity, check its prefix, and save the full URL with that customer's account or accounts. The match with `iss` must be exact.